Before 0.20.0 of self-hosted Claude Managed Agents is shut down in favor of an earlier release, it pays to check which agents that earlier release could not start sessions for. One such group is easy to identify: agents that have a session advisor. An operator who redeploys the older release goes through those agents one by one and removes the advisor, making the edits while release 0.20.0 is still up.